**Q: We're setting an AI budget and can't agree where to economize. I recall Shopify's CTO saying to go cheap in production and spend on development. Is that his view?**

That is his rule. Shopify CTO Mikhail Parakhin gave it on Office Hours with Boris Cherny, the claude.com series in which the creator of Claude Code talks with technical leaders. Parakhin's approach to spending on AI has two halves: save money on production by using cheaper models, and invest in development. In the same conversation he described how Shopify built a prediction system to help merchants be more successful.